**Q: Do we have to overhaul our whole dev process on day one to use Claude Code, or can we ease into it?**

You can ease into it. Claude Code, Anthropic's agentic coding tool, fits into existing development workflows through terminal integration. In its article "How to scale agentic coding across your engineering organization," Anthropic says teams can bring the tool into their current practices gradually. The suggested path begins with specific tasks, with testing and documentation given as examples, and only later expands to complete feature development. A team could, for instance, have Claude Code write tests for existing code first and hand it whole features at a later stage.